A financial newsletter wants Claude to look up current figures online, then run calculations on them for a weekly digest. The developer planned to do the arithmetic on her own server to avoid paying for sandbox time.

That detour is not needed for cost reasons. On the Claude API, the code execution tool is free when used with web search or web fetch. The condition is the tool version: the request must include `web_search_20260209` (or later) or `web_fetch_20260209` (or later). Code execution calls then carry no charge beyond standard input and output token costs.

She adds one of those versions to the request alongside code execution. The web tools keep their own pricing: web search costs $10 USD per 1,000 searches plus tokens, and web fetch has no charge beyond tokens. Without either tool, code execution is billed by execution time.